Display code for Claude's reasoning summaries should never assume that there is text to show. On the Claude API, a summary can be absent even when nothing went wrong and the response ended normally, which leaves the block's `thinking` field as an empty string. An app can skip rendering such a block, but that has no bearing on the conversation history. The block is sent back as usual, provided it carries a `signature`, the encrypted copy of the full thinking.